Seven days of overlap is the default when Anthropic's verifier for the beta Access Transparency transparency log re-reads the Activity Feed. The starting point is the `created_at` of the newest event seen on the prior run, minus those 7 days. Since the feed delivers within 2 business days, an event that arrives late still lands inside the window of a later run, and so does one listed out of order. This is how `axt-verify run` behaves unless you change the duration with its `--overlap` flag.